Mercer Advisors and BlackRock both gave statements in Anthropic's announcement of Claude for Financial Advisors. Mercer Advisors said: "Claude helps our teams to work seamlessly across clients' financial lives, while judgment and accountability stay with the advisor." BlackRock described its work with Anthropic as an important step in its broader effort to bring its portfolio intelligence and asset allocation expertise to more advisors.